A company that serves many end customers through the Claude platform may want every request to identify which of those customers it was made for. To make that possible, the company first registers its end customers with Anthropic, one record per customer. The interface that handles this registration is the User Profiles API, and each registered customer is called a user profile.